**Worked example: a five-slide deck from one Python script**

A developer wants Claude to produce a PowerPoint file about renewable energy. The tool for this is the PowerPoint Agent Skill, one of the pre-built Skills that Anthropic offers in the Claude API. With a Python SDK `client` already set up, the whole request is:

```python
response = client.messages.create(
    model="claude-opus-5-6",
    max_tokens=16000,
    container={
        "skills": [{"type": "anthropic", "skill_id": "pptx", "version": "latest"}]
    },
    messages=[
        {
            "role": "user",
            "content": "Create a presentation about renewable energy with 5 slides",
        }
    ],
    tools=[{"type": "code_execution_20260521", "name": "code_execution"}],
)
```

The deck is built inside the code execution container and stored there as a file. What `response` carries is a file reference with a file ID, so two jobs remain: find the ID, then fetch the file through the Files API.

The following loop parses the result types that current code execution tool versions return. It keeps blocks of type `bash_code_execution_tool_result` whose content is a `bash_code_execution_result`, and reads `file_id` from each output inside.

```python
file_id = None
for block in response.content:
    if block.type == "bash_code_execution_tool_result":
        if block.content.type == "bash_code_execution_result":
            for output in block.content.content:
                file_id = output.file_id

if file_id:
    output_path = Path(tempfile.gettempdir()) / "renewable_energy.pptx"
    file_content = client.files.download(file_id=file_id)
    file_content.write_to_file(output_path)
    print(f"Presentation saved to {output_path}")
```

Because `file_id` starts as `None`, the `if file_id:` check skips the download when the loop found nothing. When an ID exists, `client.files.download` retrieves the file and `write_to_file` saves it as `renewable_energy.pptx` in the system temp directory. The script's imports need to supply `Path` and `tempfile`.